**I compared `call.evaluatedPermission()` straight to the `ASK` constant in my Managed Agents code and it never matches. What's the right check in Java?**

`evaluatedPermission()` returns an `Optional`, so wrap the constant in `Optional.of(...)` and compare the two with `equals`. The enum `BetaManagedAgentsAgentEvaluatedPermission` lives in the package `com.anthropic.models.beta.sessions.events` of the Anthropic Java SDK.

```java
import com.anthropic.models.beta.sessions.events.BetaManagedAgentsAgentEvaluatedPermission;
import java.util.Optional;

var ask = Optional.of(BetaManagedAgentsAgentEvaluatedPermission.ASK);

// inside the loop over session events
if (event.isAgentToolUse()) {
    var call = event.asAgentToolUse();
    if (call.evaluatedPermission().equals(ask)) {
        System.out.println("Waiting for a decision on " + call.name());
    }
}
```

A match means the tool call has paused and the session is waiting for your allow-or-deny confirmation. Run the same comparison on MCP tool calls, which you read with `event.asAgentMcpToolUse()`.